**Q: We haven't set up Workload Identity Federation. Can we still install MCP tunnels with Helm, and what extra work is it?**

You can, using manual provisioning, which skips programmatic access. For the Anthropic Helm chart for MCP tunnels (research preview on Claude Platform), the manual path always starts from a tunnel created in the Claude Console. Record three things about it: the tunnel ID (`tnl_...`), the tunnel token and the tunnel domain.

The credential work then falls to you. Generate a certificate authority (CA) and a server certificate yourself, with `openssl` 1.1.1 or later available for that path. Register the CA in the Console. Finally, hand the credentials to the cluster as Kubernetes Secrets.